Helen's IT team reaches Claude through Microsoft Foundry, and a support manager has asked her to remove an obsolete revision of a ticket-triage skill. She began from a command written for `api.anthropic.com` and wants to know what must change for her Azure resource.

Two things differ: the URL and the authentication header. On Microsoft Foundry, the Delete Skill Version request goes to the resource's own hostname with an `/anthropic` prefix, and the key is sent in the `api-key` header:

```bash
curl https://$ANTHROPIC_FOUNDRY_RESOURCE.services.ai.azure.com/anthropic/v1/skills/$SKILL_ID/versions/$VERSION \
    -X DELETE \
    -H 'anthropic-version: 2026-10-21' \
    -H "api-key: $ANTHROPIC_FOUNDRY_API_KEY"
```

Helen sets `ANTHROPIC_FOUNDRY_RESOURCE` to her resource, `ANTHROPIC_FOUNDRY_API_KEY` to her key, and `SKILL_ID` and `VERSION` to the skill and the version ID. The key appears bare after `api-key:`, with no `Bearer` prefix, and the `anthropic-version` header matches the one in her original command.